A beekeeping advisor built on the Claude API uses prompt caching, which reuses the start of a prompt when its bytes match an earlier request. The developer prints turn six and turn seven, sees that the bodies aren't equal, and concludes that caching can't work for a chat that keeps getting longer.

Equality of whole requests is the wrong test. Adjacent payloads in a growing conversation are supposed to differ at the end, where the newly appended turn sits. The part to check is the overlap: everything in the turn-six prompt should reappear at the start of the turn-seven prompt, byte for byte. Caching is a prefix match, so an edit inside that overlap invalidates everything after it. Remove the `cache_control` markers (the cache breakpoints) before comparing, because a marker that moves forward each turn always differs and is harmless.